**How to watch Claude Code's edits with the /diff panel**

Claude Code has a diff panel that shows your uncommitted changes while Claude is editing. A diff is a view of the differences between versions of a file, and uncommitted changes are edits that have not yet been saved to a Git commit. Anthropic's changelog entry for the feature, titled "See your changes in a diff panel in Claude Code," lists its surface as the CLI (the command-line interface) and its department as Engineering.

1. **Work in fullscreen mode.** The changelog describes the panel as a feature of Claude Code's fullscreen mode, so that is the condition for using it.

2. **Toggle the command.** In fullscreen mode, toggle:

```
/diff
```

3. **Look beside the conversation.** A panel opens next to the conversation and displays your uncommitted changes as Claude edits. The illustration in Anthropic's changelog shows the panel listing a file named `refunds.js` with one added line.

4. **Review while Claude works.** According to Anthropic, the panel lets you check what Claude is doing while it does it. You can catch a wrong turn early, as the edits are being made.

Anthropic notes two steps that the panel makes unnecessary for this kind of review. You do not have to switch windows to see the changes, and you do not have to run `git diff`, because the changes appear beside the conversation in Claude Code.